**Deployment (Claude Managed Agents, beta)**

A deployment in Claude Managed Agents, a beta of the Claude API, is a configured instance of an agent. It binds the agent to everything needed to run it autonomously, which comes to four things: an environment, credentials, initial events and a schedule. The schedule is optional, so a deployment can exist without one. The Claude API represents a deployment as a `BetaManagedAgentsDeployment` object.